**Am I reading this correctly that `mediaTypes` in Zoom's RTMSManager is a bitmask, so audio plus transcript comes out to 9?**

Yes. RTMSManager, the library in Zoom's official samples for Realtime Media Streams (RTMS), takes `mediaTypes` as a bitmask, a single number in which each media type has its own bit. AUDIO is 1 and TRANSCRIPT is 8, so combining them with the bitwise OR operator gives 9, which selects audio and transcript together. The RTMS quickstart in the Zoom plugin for Claude writes it with named constants inside the options passed to `RTMSManager.init`:

```javascript
// Use bitmask: AUDIO(1) | TRANSCRIPT(8) = 9
mediaTypes: RTMSManager.MEDIA.AUDIO | RTMSManager.MEDIA.TRANSCRIPT,
```